**A teammate built a custom Skill on claude.ai. It's the same company and the same Claude, so my API app can already use it, right?**

It can't. Custom Agent Skills do not sync across surfaces, where a surface means a place in which Skills run: the Claude API, claude.ai or Claude Code. The separation holds in both directions. A Skill added on claude.ai or in Claude Code isn't available to the API, and a Skill uploaded to the API isn't available on claude.ai or in Claude Code.

Get the Skill's directory from your teammate and upload it through the Skills API. Each surface requires its own upload and its own management, so later changes to the claude.ai copy won't reach your API copy.